# On-call runbook: cache reads dropped to zero

**Trigger:** `usage.cache_read_input_tokens` falls to zero on Claude API traffic that sends the cache diagnostics object, `diagnostics`, with a real `previous_message_id`.

**Step 1. Pull `diagnostics.cache_miss_reason.type` from affected responses.** The value is one of `model_changed`, `system_changed`, `tools_changed`, `messages_changed`, `previous_message_not_found` or `unavailable`.

**Step 2. Follow the entry that matches.**

- *`model_changed`.* Check whether a router, an A/B test or a fallback selected a different `model` partway through a conversation. Each model has its own cache, so the earlier prefix cannot be reused. Pin one model per cached conversation.
- *`tools_changed`.* Diff the `tools` arrays of consecutive requests. Look for additions, removals and reordering, then for `input_schema` JSON whose serialization varies from call to call. Ship a fix that sends the same list in a fixed order with deterministic serialization, such as sorted keys.
- *`messages_changed`.* Inspect any code that shortens or edits history, and any layer that rebuilds assistant turns or `tool_result` blocks before resending. History should be append-only, with assistant `content` and tool results echoed exactly as they were.
- *`unavailable`.* The API had no diagnostic information to give, although it handled the request as usual. One cause is a very long conversation in which the divergence lies past the comparison horizon. When the type keeps recurring, switch to the manual troubleshooting checks for prompt caching.

**Step 3. Recheck after deploying.** A response reports the earliest divergence and nothing after it. Clearing one cause can expose a second that was concealed behind it, so keep the incident open until fresh responses stop reporting a `*_changed` type.